**`MCP_TIMEOUT` and other remedies for slow MCP servers**

`MCP_TIMEOUT` is the environment variable that extends the connection limit for MCP (Model Context Protocol) servers in the Claude Agent SDK, but it is not the only remedy for a server that needs more startup time. Also consider three other steps: switch to a lighter-weight server if one is available, pre-warm the server before starting your agent, and check the server's logs for causes of slow initialization.